**Would changing the credential type get our sandbox calls through?**

*The limited-sandbox rules keep talking about who owns the API key. So if we stop using API keys in our Managed Agents sandbox code and authenticate some other way, we're outside the rule?*

Don't count on it. Claude API access tokens and other Claude credentials can also fail on the calls that are restricted from `limited`-networking cloud sandboxes in Claude Managed Agents (beta). A new kind of credential leaves the call where it was, inside the sandbox. Replacing another organization's key with an access token from the session's organization is also something you should not do. Move the affected calls out of the sandbox, or, for a call that can't move, check whether you can trust the organization that owns its credential.